A Go backend for a parcel-locker network prints two SDK constants in its version banner, one for Vertex and one for Bedrock. The maintainer bumps the Anthropic Go SDK to the release for Claude API version `2026-10-21`, and the CI build goes red on an image with an older toolchain.

Two Go-specific changes apply to this release. First, it requires Go 1.25 or later, so the CI image and developer machines need at least that toolchain. Second, `vertex.DefaultVersion` and `bedrock.DefaultVersion` are removed, so any reference to either name has to come out of the code.

The maintainer updates the build image to Go 1.25 or newer, searches the repository for `DefaultVersion`, and deletes the two entries from the banner. A project that never mentioned those names only has the Go version requirement to meet from this pair of changes.